**Q: My tfcompat run in terraform-provider-anthropic exited 1. So my change definitely broke something?**

Not necessarily. `tfcompat`, which compares a provider built from checkout OLD with one built from checkout NEW, exits 1 whenever there are findings, and a path it could not test is itself a finding, of kind `uncovered`. So check the kind of each finding first. The three exit codes are:

- **0:** every settable path of OLD was tested, and NEW is no worse.
- **1:** there are findings, including any `uncovered` paths.
- **2:** the tool could not run.

An exit of 0 therefore says two things at once: coverage of OLD's settable paths was complete, and NEW treated nothing worse.